**How do we switch on the usage and cost endpoints in the Claude Enterprise Analytics API, and who in our organization has to do it?**

The organization's Primary Owner handles the setup, which takes two steps. First, the Primary Owner turns on access at `claude.ai/admin-settings/api-access`. Second, the Primary Owner creates a key with this scope:

```
read:analytics
```

These are the starting steps Anthropic gave on May 7, 2026, for the four endpoints that report token usage and USD cost: `user_usage_report`, `user_cost_report`, `usage_report` and `cost_report`. At that date, the endpoints were in public beta for Claude Enterprise organizations on consumption plans.